A Claude API response can come back with `stop_reason: "refusal"`, and migrated code tests for that value first and reads the response content afterward. Projects whose fallback logic dates from earlier preview shapes have that logic brought up to date in the same step. These two edits make up the refusal handling portion of `/claude-api migrate`, which belongs to the `claude-api` skill bundled with Claude Code.